Priya runs a nightly job that sends thousands of product descriptions to Claude for translation in a single submission. When the submission fails, her log shows only "400", and she has been guessing at causes.

Her job uses the Message Batches API on the Claude API, which processes many Messages API requests at once and is called with `POST /v1/messages/batches`. When this endpoint fails with one of its own errors, the response body names the cause in `error.details.error_code`, for example `organization_on_hold` (status 400) or `enforced_spend_limit_reached` (status 429). Priya should log that field next to the status:

```bash
jq -r '.error.details.error_code' response.json
```

Her handler still needs a fallback branch, because creating a batch can also return the general HTTP errors that any Claude API method can return.